The developer of a bedtime-story app wants failed generations to recover quietly, but only when a second attempt has a chance. He needs to know which Claude API failures are worth sending again.

Three error types are retryable:

- 429 `rate_limit_error`, when the cause is too many requests
- 500 `api_error`, an Anthropic service issue
- 529 `overloaded_error`, when the API is temporarily overloaded

One exception matters. A 429 can also be caused by a monthly spend cap, and that 429 is not retryable, so the status code alone does not settle the question. The codes 400 `invalid_request_error`, 401 `authentication_error`, 402 `billing_error`, 403 `permission_error`, 404 `not_found_error` and 413 `request_too_large` are not retryable either. His app retries 500, 529 and ordinary rate-limit 429s, and reports the spend-cap 429 and those six codes straight away.